A dependency-update service opens pull requests with Claude Opus 5, and nearly all of them pass tests. Its developer doubts that a newer model could help when so little room remains to improve.

The gain to look for is cost. Where an older Claude model already solves most tasks, the cost of each attempt decides the saving from an upgrade, since the pass rate barely moves.

Anthropic measured such a case on a subset of the SWE-bench Pro coding benchmark, with each model at its default effort (the setting that governs thinking, tool calling, and self-verification). Claude Opus 5 at `high` solved 91.9% of tasks. Claude Opus 5.5 at `medium` solved 92.8%, about the same, for 78% less per solved task. At Claude Opus 5's prices, the saving would be about 69%.

The developer should run sample updates on both models and compare cost per solved task, even if scores look tied.